Printing every host rule in a Claude Tag Bundle, most recent first, takes a short Python SDK loop against the beta Claude Tag API for Claude Enterprise organizations. The rules are domain entries, and the method is `domains.list`, which takes the Bundle's `capp_` ID and pulls additional pages as the loop advances:

```python
client = anthropic.Anthropic()

for entry in client.beta.organization.claude_tag.bundles.domains.list(
    "capp_011CZkZjLP1cWxj5EtMmdgbq"
):
    print(entry.id, entry.match.hosts)
```

An audit isn't complete with this output, because it leaves out hosts that credentials allow; check the Bundle's credentials as well.